**Q: I believe a promotion on a product family in commerce-agents counts each variant against the change limit separately. True? And what about editing descriptions?**

A: True. In Anthropic's commerce-agents merchant agent, a promotion may name either a variant or a family, the parent record with options. On a family id it expands to one line per variant, each with its own before and after values, and each line counts toward the items-per-change limit.

Content edits can also name either. On a family id, the edit changes the shared content. If your backend's variants share the family's content fields, it refuses edits to those fields on an individual variant, which is how the retail example behaves.